**`first_id` in List Models**

`first_id` is a top-level field, typed as string or null, in the beta Claude API's List Models response (`GET /v1/models`). It reports the first ID in the `data` list of models. Its use is backward pagination: when supplied as the `before_id` query parameter, it acts as a cursor, and the endpoint returns the page of results immediately before that model. That page is the previous one.